# Checking an Amplitude connector in Claude Tag, and reading the result

A connector in Claude Tag is a credential that Claude holds for an organization and can use in the channels where the connector is on. The Amplitude connector comes in two forms: an API key route, built on a project API key and secret key, and a sign-in route, in which Claude acts as a dedicated Amplitude user through Amplitude's MCP server. One test serves both. In a channel where the connector is on, open a new thread and send:

```text
@Claude can you reach Amplitude? List a few of our event types.
```

Once the connector is live, Claude's reply contains event types from Amplitude, whichever route the admin chose.

On the sign-in route, a saved connector and an allowed request are separate matters. Signing in establishes which account Claude uses. What that account may read and change is then up to Amplitude, and the user's roles and project access are applied to every request that Claude makes through the connector. The `GET` restriction, a setting that limits a credential to read requests, covers only the API key route's key pair and plays no part here.

This explains where to look when the sign-in succeeded and Claude still reports that Amplitude denied a request. Suppose the event-type test passes, and a later request to update a dashboard in another project is refused. The admin should open Amplitude and check the dedicated user's role and its access to that project.